Telling an agent in Claude Managed Agents where GitHub's MCP tools are found involves no secrets. The agent definition records only the kind of server, a name for it and its address, leaving the OAuth credential to the session's vault. For GitHub the kind is `"url"`, the name can be `"github"`, and the address is `https://api.githubcopilot.com/mcp/`. This declaration is one entry in the agent's `mcp_servers` list, shown here as a Python dictionary:

```python
{"type": "url", "name": "github", "url": "https://api.githubcopilot.com/mcp/"}
```